**Our apps already call Claude on the Google managed offering, so I figured permissions are sorted and we can ship once the code compiles against Anthropic managed. Am I missing steps?**

Yes, several. Setting up access is its own step in the migration: grant the IAM role `roles/claude.user` to every identity that will call Claude Models on Google Cloud (Anthropic managed), and set your project and workspace ID as environment variables. You also install the SDK package that provides the new client.

Compiling isn't the finish line either. Send a test request first to confirm that the setup works, and only then run your own code. If a call fails with a permission error, troubleshoot the account setup. The last check comes before production traffic leaves Claude Models on Google Cloud (Google managed): review the rate limits for the Anthropic managed offering.